**How many skills ship with Quora Ads Optimizer from Automations.app? Names, please.**

Six skills are included in the Quora Ads Optimizer - Automations.app plugin in the Claude marketplace:

- `quora-ads-account-review` audits Quora Ads accounts.
- `quora-ads-bidding-pacing` diagnoses bids, targets and pacing.
- `quora-ads-campaign-plan` plans objectives, ad-set structure, budgets and measurement.
- `quora-ads-contextual-targeting` helps choose among Question, Topic and Keyword Targeting.
- `quora-ads-conversion-measurement` reviews Quora Pixel and CAPI measurement.
- `quora-ads-creative-brief` drafts and reviews text, image and video ad concepts.

Every name begins with the prefix `quora-ads-`, and the remainder indicates the area of work that the skill covers.